# Self-test: plugin access in Claude Enterprise

These questions cover the Plugins API. Installation settings control organization-owned plugins, with an organization-wide setting and at most one setting per role-based access control group. Shares control member-owned plugins.

**1.** The organization-wide value is `auto_install`. Noor belongs to Finance (`not_available`) and Audit (`available`). What does she get?

**2.** The organization-wide value is `required`, and Sales holds `not_available`. What does a member of Sales alone see?

**3.** You create a plugin through the API in a marketplace (a container of plugins) where nobody set a default. Who sees it?

**4.** Audit is deleted. What happens to its settings?

**5.** The shares list shows a member's plugin shared with every member. Can everyone use it, and can you revoke the share through the API?

## Answers

**1.** `available`. When a member's groups hold settings, the most permissive wins, ranked `required`, `auto_install`, `available`, `not_available`. The organization-wide value reaches only members in no such group.

**2.** The plugin is hidden. Group settings replace the organization-wide value; they are not added to it. For that reason, a move from a pilot group to everyone has two steps: set the organization-wide value, then remove the group's setting.

**3.** Nobody. The plugin begins without settings and inherits the marketplace default, which is `not_available` unless someone set one.

**4.** They are removed from every plugin.

**5.** Access is uncertain. If that kind of sharing is turned off in the organization's claude.ai settings, the share stays listed but gives no access while it is off, and the list does not show this. The API cannot change shares; the owner manages them in claude.ai, for every member, a group, or named members.